A 46% higher rate of free-to-paid conversion is what Descript reported for users who engaged with its AI agent, measured against free users who were otherwise active but did not engage with it. On adoption, the video editing company said that 30%+ of all Descript projects involved the agent at some stage of their lifecycle. Both figures describe Underlord, the agent that runs on Claude.